After a long refactoring session, Malik wants to see exactly which tools Claude ran. He also wants to leave that view with a key of his own choosing.

Claude Code's transcript viewer shows detailed tool usage and execution, and `Ctrl+O` toggles it. To exit, he presses `q`, `Ctrl+C`, or `Esc`. All three exit keys can be rebound through the `transcript:exit` action.

Some shortcuts inside the viewer depend on which renderer is active. For example, `{` and `}` require fullscreen rendering, while `Ctrl+E` is available in the classic renderer only. If a viewer key does nothing, Malik can check his renderer by running this command with no argument:

```
/tui
```

It tells him which renderer is active, and from that he knows which set of viewer shortcuts applies.